**Stating a tool's purpose and its return value in words**

A figure such as 100 could be read as a monthly, yearly or one-time amount, and a list of argument types says nothing about which one applies. Anthropic's car insurance chatbot for the Claude API settles this inside the tool definition, with the text "Calculate the insurance quote based on user input. Returned value is per month premium." Both the action and the meaning of the output are covered there. This text is the value of the `description` key for the client-side tool `get_quote`.